In the Python SDK for the Claude API, an `except anthropic.BadRequestError as e` clause around `client.messages.create(...)` is where Agent Skill errors get handled. Inside it, test `"skill" in str(e)` to identify a Skill-specific error, and re-raise anything else.

```python
client = anthropic.Anthropic()

try:
    response = client.messages.create(
        model="claude-opus-5-6",
        max_tokens=4096,
        container={
            "skills": [
                {
                    "type": "custom",
                    "skill_id": "skill_01AbCdEfGhIjKlMnOpQrStUv",
                    "version": "latest",
                }
            ]
        },
        messages=[{"role": "user", "content": "Summarize the quarterly figures"}],
        tools=[{"type": "code_execution_20250825", "name": "code_execution"}],
    )
except anthropic.BadRequestError as e:
    if "skill" in str(e):
        print(f"Skill error: {e}")
    else:
        raise
```